**Under SEP-2575's principles, can an MCP request lean on something the client sent earlier?**

Not if that can be avoided. The first and most preferred design principle in SEP-2575, the Model Context Protocol (MCP) proposal created on 2025-06-18, was to prioritize statelessness. Whenever possible, a request must be self-contained: it supplies all the information the server needs to process it, without relying on state from previous requests. The qualifier "whenever possible" matters, because two lower-ranked principles covered the remaining cases, namely passing references to state in every request and, as a last resort, real statefulness. SEP-2575 is a Final, historical record, so the current MCP specification and its changelog hold the authoritative requirements.